Kwame runs infrastructure for a logistics firm and has pointed the company's Claude Code Action workflows at a different API address by setting a custom `ANTHROPIC_BASE_URL`. He wants to know whether the action will still screen out throwaway line comments before they land on pull requests.

It will not. Ordinarily, an inline comment created through `mcp__github_inline_comment__create_inline_comment` without `confirmed: true` is buffered and then classified after the session ends, so real review comments post and test or probe comments are filtered. With a custom `ANTHROPIC_BASE_URL`, Claude Code Action posts the buffered comments without classifying them.

For Kwame, this means the filter that normally keeps subagent test comments off pull requests does not apply in his setup, and such comments can be posted alongside the real feedback.